**We changed the marketplace default last week and one plugin ignored it. How do I get it back in line without wiping the per-team exceptions?**

Check `organization_installation_preference_inherited` on that plugin. If it is `false`, the plugin holds its own organization-wide setting, which overrides the default. In the Claude Enterprise Plugins API you remove that setting with a key that has the `write:plugins` scope:

```
DELETE /v1/organizations/plugins/{plugin_id}/installation_settings/organization
```

Afterward the flag turns `true`, and the plugin takes its marketplace's default and follows any later change to it. Settings held by groups are left untouched, so your team exceptions survive. This applies to organization-owned plugins. If the plugin is already inheriting, it has no setting to remove and the call returns `404`.